**Decision guide: hard sorting calls in the speed-to-lead skill**

In Anthropic's Small Business plugin, the speed-to-lead skill has Claude sort inbound inquiries as Hot, Qualified, Unclear or Out of scope. A good inquiry usually lands in Qualified, which means it fits the owner's profile, carries no time pressure, and receives a reply and a booking. Four sorting rules cover the harder cases.

*Is the fit only marginal, but the need urgent?* Sort it as Hot, the bucket that routes to a human now. Urgency beats fit for routing. The skill's example is a marginal-fit message saying "our unit failed and we open tomorrow," which counts as hot. The two factors have separate jobs: fit determines what to say, and urgency determines how fast a human sees the inquiry.

*Could it belong in either of two buckets?* Take the more attentive one. The two possible mistakes are unequal in cost. A qualified lead treated as hot costs the owner one glance, while a hot lead treated as qualified can cost the job.

*Is the sender rude?* Tone does not make an inquiry out of scope, because that bucket is about fit. A rude inquiry that fits remains qualified. Claude routes it and lets the owner decide.

*Does the message ask about several things?* It still gets one bucket. When someone asks about three things, Claude sorts on the one with the highest value.